Every month, the organization admin at a mobile game studio clicks through the Claude Console and copies the state of the studio's keys into a spreadsheet by hand. He would like a script to do the inventory.

Claude Platform's Admin API, which manages an organization, fits this job. Organization admins who automate key management can use its endpoints, such as List API Keys and Retrieve API Key. The Admin API authentication page covers which credentials these endpoints accept.

His script can read each key's `status`. A disabled key is reported as `"inactive"` and a re-enabled key as `"active"`. A deleted key still appears in List API Keys with `status: "archived"`. The script should leave the `anthropic-workspace-id` header out of these calls, because Admin API requests refuse it.